**Q: With third-party Claude Desktop, where do my chats get saved? I figured they'd sit in my Anthropic account like usual.**

That describes standard Claude Desktop, which identifies you by an Anthropic account and keeps conversations on Anthropic's backend. Claude Desktop on third-party (3P), the mode that routes inference through your organization's chosen provider, works differently on both points.

For identity, it uses a random device identifier, plus an account where the deployment uses one. For storage, it keeps conversations on the local disk of your machine. The exception is SSH remote sessions, which Claude Code runs on a remote host. Those conversations are also stored on that host.